Whatever a runner's egress rule permits, a Claude Code session on that runner can reach. In a self-hosted environment, the recommended target for that rule is a single component: the self-hosted Agent Proxy, a public beta proxy in your own network, when you use one. The runner's registration and polling go through it by default, and it is also where Claude Code directs the session's requests, Anthropic API calls among them. Restrict the egress rule to the proxy rather than leaving it broader.